The user profile ID is correct, yet a Claude Platform vendor can't create the enrollment link its customer needs to apply to Anthropic for zero data retention (ZDR). Timing is one thing to allow for, since access can take a few minutes. The vendor also verifies two items: acceptance of the Platform Zero Data Retention terms, and the organization's **Customer use** setting. A failure that persists goes to the account team. These checks apply when link creation returns `404`.